`brew install anthropics/tap/ant` is the Homebrew command that installs Anthropic's `ant` CLI on macOS.

```bash
brew install anthropics/tap/ant
```

Homebrew is one of three install routes. A curl script serves macOS, Linux and Windows Subsystem for Linux (WSL), and `go install` installs the tool from source. Whichever route you take, `ant` is the CLI used to sign in for local development with Claude Managed Agents (beta) on the Claude API.